**Fiscal.ai goes past the basic financials, right? KPIs and segments too?**

Yes. Beyond core financials, the Fiscal.ai server for Claude provides three further kinds of data, as its Claude marketplace listing describes. The first is company-specific KPIs, or key performance indicators, which are measures particular to an individual business. The second is revenue segments, meaning a company's revenue broken into its component parts. The third is adjusted metrics. These sit on top of the fundamental metrics and ratios that Fiscal.ai supplies, so an analyst working in Claude can look at a company's own operating measures and segment breakdown alongside the standard numbers.